**Which API version do my C# requests use?**

*I've never chosen an API version in my code, just `new AnthropicClient()`. Do my calls go out unversioned, or do they float to whatever is newest?*

Neither. Each request to the Claude API uses an API version, and with the Anthropic C# SDK that version follows from the package you installed. Your requests use the API version that was current at the time your SDK's major version was released. This client, for example, gets its API version from the major version of the `Anthropic` package in the project:

```csharp
using Anthropic;

AnthropicClient client = new();
```

When a newer API version comes out, your application stays where it is until you upgrade to a new major version of the SDK.